Devin is designing a table for an admin screen that shows how Claude is configured in each Slack channel, and he has been guessing at column names. The example response of the beta Claude Tag List Slack Channels endpoint (`GET /v1/organizations/claude_tag/slack_channels`) in the Claude API gives him the real shape. Each channel object there has `id`, `type` with the value `"slack_channel"`, `created_at`, `updated_at`, `slack`, `settings` and `sources`. The `slack` object holds `channel_id` and `workspace_id`.

Both `settings` and `sources` have the same six members: `enabled`, `environment_id`, `guest_policy`, `instructions`, `model` and `reply_mode`. The example's `settings` reads:

```json
{
  "enabled": true,
  "environment_id": "environment_id",
  "guest_policy": {"type": "allow"},
  "instructions": "instructions",
  "model": "model",
  "reply_mode": {"type": "automatic"}
}
```

In the example, `sources.instructions` is an array, while the other five members of `sources` are objects.